**What single test decides where an attempt gets written in a Claude API eval runner?**

Ask whether the attempt produced scorable output.

- **No scorable output:** write it to `errors.jsonl`, a sidecar file kept beside the results, and tag it with a failure class (harness/serving error, timeout or served-model mismatch). It never goes into `results.jsonl`.
- **Output produced:** write a row to `results.jsonl` that carries the response's `stop_reason`. If the response hit `max_tokens`, the row also gets `status: truncated`, so the clipped answer is counted and shown without being averaged in as wrong.

A call that timed out therefore belongs in the sidecar, while a reply that was cut off at the token limit stays in the results with its truncation marked.